An aquarium's engineer has matched every fingerprint but one. The page for the link between claude.ai and the tank-maintenance server lists a signing authority that no one on the team recognizes, and the administrator offers to remove it and move on.

Removal alone may not settle the matter. On a Claude Enterprise MCP tunnel, a certificate authority (CA) under **Certificates** that nobody can account for is handled together with an Owner through the procedure for revoking an unused certificate. Its first job is to rule out an innocent explanation: an old CA that one of the installs still serves.

If that check explains nothing, the team must also follow the response to a compromised MCP tunnel. This holds even when the Owner has already revoked the unexplained CA.